Reviewing her team's sent mail, Hannah, a support manager at a payroll company, notices sentences in which nobody seems to be doing anything. The messages also use internal project names that customers have never heard and arrive as long unbroken blocks.

The writing style rules in the `/draft-response` skill, part of Anthropic's customer-support plugin, address each of these habits. They tell Claude to use active voice, so "We'll investigate" replaces "This will be investigated". The word "I" is for personal commitments and "we" is for team commitments. Assigned actions name a specific person, as in "Sarah from our engineering team will...". Drafts use the customer's terminology rather than internal jargon, and long responses are broken up with headers or bullet points. These rules fit the skill's core principles of being specific and owning the problem.